**Q: I'm logged in to an Anthropic account in Claude Code already. My company now wants us on Claude Models on Google Cloud (Anthropic managed). Must I log out first, and who gets the bill?**

You don't need to log out of an Anthropic account, and you don't need to log in to one either. Claude Code (version 2.1.307 or later) reaches Claude through your Google Cloud project with Application Default Credentials (ADC), the Google sign-in created by this command:

```bash
gcloud auth application-default login
```

Sign in with the account that has `roles/claude.user` on the project. If you picked another account earlier, rerun the command and choose the right one. Claude Code's usage is billed through Google Cloud Marketplace, like any other request to this service.